**Planning a cutoff time for remote MCP servers**

A company that wants remote Model Context Protocol (MCP) servers blocked by noon should make the change by 11:00, because the update can take up to an hour to apply. Until someone acts, the beta MCP connector stays permitted, since the control begins enabled. An organization admin makes the change: open the Claude Console, go to **Capabilities** (https://platform.claude.com/settings/capabilities), and turn off **Allow access to the MCP connector**. That control is offered only on the Claude API, Claude Platform on AWS, and Claude Models on Google Cloud (Anthropic managed).